# A pairing session on an allow-all Inference hooks server

Two engineers at a Claude Enterprise organization, the only kind that can use Inference hooks, looked over a first AI security server: the HTTPS service that Anthropic calls for allow or deny verdicts.

```python
from http.server import BaseHTTPRequestHandler, ThreadingHTTPServer


class VerdictHandler(BaseHTTPRequestHandler):
    protocol_version = "HTTP/1.1"

    def do_POST(self):
        self.rfile.read(int(self.headers.get("Content-Length", 0)))
        verdict = b'{"action": "allow"}'
        self.send_response(200)
        self.send_header("Content-Type", "application/json")
        self.send_header("Content-Length", str(len(verdict)))
        self.end_headers()
        self.wfile.write(verdict)


ThreadingHTTPServer(("", 8000), VerdictHandler).serve_forever()
```

**Mira:** You read the body and throw it away. Why bother?

**Tomas:** It drains the request. Transcripts can run to megabytes. After that I send a 200 with a JSON allow verdict, and that is the smallest integration that works.

**Mira:** What does `protocol_version` buy us?

**Tomas:** Setting it to `"HTTP/1.1"` keeps the connection open from one verdict to the next.

**Mira:** This Python process listens on 8000 with no TLS. I could put ngrok in front for the demo.

**Tomas:** That won't work. Reverse-tunnel hosts are blocked by Anthropic's network policy. We need a public `https://` URL, so I'll use a TLS-terminating reverse proxy on a host we control.

**Mira:** And then we enforce?

**Tomas:** Not yet. This handler accepts anything, unsigned requests included, so signature verification has to be added first.

**Mira:** I saw no signature on the requests, only `Content-Type: application/json`, `User-Agent: anthropic-dlp/1`, and `Accept-Encoding: identity`.

**Tomas:** Those three are always there, along with any custom request headers the administrator configured. The `webhook-*` signature headers appear only once our organization has a signing secret.